**Q: I launch my MCP server as a subprocess and it talks over stdin/stdout. What do I put in `url` so Claude can reach it?**

There is no `url` for that setup. A local Model Context Protocol (MCP) server that communicates over STDIO, meaning standard input and output, cannot be connected directly with the MCP connector, the beta feature of the Claude Messages API for remote MCP servers.

The connector has these requirements for a server:

* It must be publicly exposed through HTTP.
* Its transport may be either Streamable HTTP or SSE.
* The `url` in its `mcp_servers` entry must start with `https://`.

A valid address looks like `https://example-server.modelcontextprotocol.io/sse`. Your server becomes connectable once it is publicly exposed over one of those two transports at an `https://` URL.